# Design note: how terminals differ under Claude Code's fullscreen rendering

Fullscreen rendering, a research-preview mode of the Claude Code CLI, handles mouse events and scrolling within the app. It still depends on what each terminal sends, and several terminals need separate treatment.

**iTerm2.** Claude Code can scroll by wheel only if the terminal forwards mouse events. Most terminals do so when an application asks, whereas iTerm2 puts the choice in each profile, under Settings → Profiles → Terminal → Enable mouse reporting. A dead wheel alongside working `PgUp` and `PgDn` points to this setting, which click-to-expand and text selection also require.

**VS Code integrated terminal.** One notch yields exactly one event here, so scrolling can seem sluggish next to Ghostty, or iTerm2 with faster scrolling enabled, both of which amplify wheel events. Claude Code can't tell the two kinds apart. This terminal is also excluded from viewing a file beside the conversation. Elsewhere, that feature opens a working-directory file when you click an underlined path in Claude's reply or a file link in a tool call, given a git repository, a width of 110 columns or more, and Claude Code v2.1.335 or later.

**JetBrains IDE terminal.** Scroll events arrive at a much higher rate than in other emulators, so a multiplier tuned for another terminal would overshoot. Claude Code therefore uses its own scroll handling and disregards `CLAUDE_CODE_SCROLL_SPEED`, the variable that multiplies scroll distance. Version 2025.2 adds wheel bugs, namely spurious arrow keys and wrong-direction events. Claude Code spots them at runtime, mitigates them automatically, and shows a hint on the first scroll when it detects the bug. Upgrading to 2025.3 or later gives the best result.